An onboarding portal at a toy maker shows each newcomer the groups and roles in the company's Claude organization, using a Compliance Access Key. The product owner now wants the available Claude add-ons on that screen too, and the developer starts drafting a request for a second credential.

A second key is unnecessary if the current one has `read:compliance_org_data`. This is the Compliance API's scope for organization metadata (names, types, roles and groups) and effective settings. While the Compliance API is on, it also grants every `GET` endpoint of the Plugins API, so the portal can call `GET /v1/organizations/plugins` to list plugins, the packages that extend Claude for members.

The scope allows neither writes nor marketplace validation. The Plugins API works for Claude Enterprise organizations only, and not for Claude Console organizations or those with HIPAA readiness enabled.